Citations marked `[web search — verify]` or `[model knowledge — verify]` are the ones a reviewing lawyer should check first, because they carry higher fabrication risk; the second tag means the citation was recalled from training data. Material retrieved through a legal research connector is labelled `[Westlaw]`, `[CourtListener]` or with the MCP tool name, and anything the user supplied is `[user provided]`. This tagging scheme, which Claude must never strip or collapse, is the "Source attribution" rule of the `hiring-review` skill in Anthropic's employment-legal plugin.